Data in a user's Rystad account stays unmodified when Claude searches Rystad Energy's analytics library through the marketplace connector. Access runs one way: documents and the library's last sync date are read, and account data is never changed. The read-only connector with this property is named Ask Analytics.